**I've run plenty of incident reviews, and redoing the analysis at write-up time wastes hours. Am I right that the workshop agent reuses earlier findings rather than starting over?**

Yes. The postmortem-report skill in Anthropic's "Ship Your First Managed Agent" workshop directs the agent to the investigators' findings in `/workspace/findings/*.json` and tells it to begin there instead of investigating again. The investigators come from Part 2 of the workshop, which adds an incident commander and one investigator per page (on-call alert). The skill also tells the agent to follow any postmortem conventions it finds in team memory; Part 3 adds memory stores holding team history and the agent's own notebook.